**Q: I assumed test inputs for a prompt have to be handwritten, which sounds miserable at any real scale. Is that right, and how many do people use?**

Writing them by hand is one option, and generating them with Claude is another. An evaluation dataset, the collection of sample inputs that you feed into a prompt to test it, can be assembled either way.

Size varies widely. According to the Claude Academy course on Claude with Amazon Bedrock, real-world evaluations might contain tens, hundreds or even thousands of different records. You can still learn the workflow with far fewer. The course's own example starts with only three questions: "What's 2+2?", "How do I make oatmeal?" and "How far away is the Moon?".